**Design note: the components and credentials of a Claude Enterprise MCP tunnel install**

A Claude Enterprise MCP tunnel connects claude.ai to private Model Context Protocol (MCP) servers through a stack that runs in the organization's network. Each deployment of that stack, whether in a cluster or on a host, counts as one install. Kubernetes installs use Helm, and Linux host installs use Docker Compose.

A typical install has three parts, each with its own job.

- `tunnel-client`, the tunnel client, holds the link to Anthropic. It connects outward with a connect token and keeps the connection up, relaying encrypted requests inward and encrypted responses outward.
- `mcp-proxy`, the proxy, is where a request is decrypted. It reads the hostname, selects the matching route and forwards the request to the MCP server behind that route.
- `setup`, the setup component, produces the proxy's server certificate along with the certificate authority (CA) that signs it.

Anthropic needs a way to verify the proxy's certificate. For that purpose `setup` adds the CA to the tunnel, using a setup token. Scheduled runs of `setup` then renew the certificate.

Four items therefore make up the tunnel credentials: the connect token, the setup token, the CA and the proxy's server certificate. The two tokens are used by different components for different purposes, the connect token by `tunnel-client` for connecting and the setup token by `setup` for adding the CA. The operating plan for an install should include tracking the expiry dates of both tokens and certificates.